**Q: Nervous first-time admin here. If I fat-finger one number in the pricing config for Claude Code, does the whole thing get thrown out?**

No, only the broken piece is lost. The config you mean is `modelPricing`, a managed setting (Claude Code v2.1.242 or later) with two fields: `overrides`, which holds one row of rates per model, and `multiplier`, which scales every computed cost.

When a row contains a rate that Claude Code can't parse, it drops that row and keeps everything else. When the `multiplier` is the part it can't parse, it drops the `multiplier` and keeps the rest of the setting, including your rows. So a typo in your `claude-sonnet-4-6` row removes that row, while the rows for your other models and a valid `multiplier` continue to apply.